**Required fields for a Claude Tag `oauth2_jwt_bearer` credential?**

In the Claude Tag API (beta, Claude Enterprise only), set `auth.type` to `oauth2_jwt_bearer` and put four required fields beside it in `auth`:

- `private_key`: the secret, an unencrypted RSA private key in PEM format.
- `token_endpoint`: the HTTPS URL that exchanges the signed JSON Web Token (JWT) for an access token. It can't have an IP address, username, query, or fragment.
- `issuer`: the JWT's `iss` claim.
- `audience`: the JWT's `aud` claim.

Three more fields are optional. `subject` sets the `sub` claim, `scope` sets the `scope` claim, and `jwt_lifetime_seconds` is an integer for how long the JWT stays valid. The lifetime defaults to 300 and accepts 1 to 3,600.